**Production values for `trigger` and `clear_at_least`**

`trigger` and `clear_at_least` tune `clear_tool_uses_20250919`, the Claude API context editing strategy that clears old tool results. The Claude Cookbook memory tutorial (for Claude Sonnet 4.6, dated May 22, 2025, context management in beta) recommended triggers of 30-40k tokens in production and called its own 5,000-token trigger a low demo threshold. For `clear_at_least`, it suggested values such as 3000-5000 tokens when tool results are large, as with web search or code execution. Memory tool results are small, about 50-150 tokens each.

```python
{"type": "clear_tool_uses_20250919",
 "trigger": {"type": "input_tokens", "value": 35000},
 "keep": {"type": "tool_uses", "value": 5},
 "clear_at_least": {"type": "input_tokens", "value": 3000}}
```